`Refresh` is the nested field of `anthropic.BetaManagedAgentsMCPOAuthCreateParams`, the Go SDK beta struct for a new MCP OAuth credential in a Claude Managed Agents vault. Its type, `anthropic.BetaManagedAgentsMCPOAuthRefreshParams`, has `TokenEndpoint`, `ClientID`, `Scope`, `RefreshToken` and `TokenEndpointAuth`. Beside it sit `MCPServerURL` and `AccessToken` as plain strings and `ExpiresAt`, built with `anthropic.Time`.

```go
create := &anthropic.BetaManagedAgentsMCPOAuthCreateParams{
    MCPServerURL: "https://mcp.slack.com/mcp",
    AccessToken:  "xoxp-...",
    ExpiresAt:    anthropic.Time(time.Date(2026, time.April, 15, 0, 0, 0, 0, time.UTC)),
    Refresh: anthropic.BetaManagedAgentsMCPOAuthRefreshParams{
        TokenEndpoint: "https://slack.com/api/oauth.v2.access",
        ClientID:      "1234567890.0987654321",
        Scope:         anthropic.String("channels:read chat:write"),
        RefreshToken:  "xoxe-1-...",
        TokenEndpointAuth: anthropic.BetaManagedAgentsMCPOAuthRefreshParamsTokenEndpointAuthUnion{
            OfClientSecretPost: &anthropic.BetaManagedAgentsTokenEndpointAuthPostParam{
                ClientSecret: "abc123...",
            },
        },
    },
}
```